To tell the Zoom Video SDK for Web which language a user is speaking, an app picks a value such as `English` from `LiveTranscriptionLanguage`, an import of `@zoom/videosdk`, and hands it to the transcription client. The transcription guide in the Zoom plugin for Claude (repository anthropics/knowledge-work-plugins) does this by awaiting the method `setSpeakingLanguage()`.

```javascript
import { LiveTranscriptionLanguage } from '@zoom/videosdk';

const transcriptionClient = client.getLiveTranscriptionClient();
await transcriptionClient.setSpeakingLanguage(LiveTranscriptionLanguage.English);
```